`config.py` is the Python file that you edit when setting up a breakout in the anthropics/agent-sdk-workshop repository, where a breakout is an agent folder under `02-breakouts/`. In it you pick the agent's tools and write its prompt. For a breakout named `my-agent`, the path is `02-breakouts/my-agent/config.py`. The `data/` folder beside it, `02-breakouts/my-agent/data/` in this example, holds the breakout's JSON data.